**Q: If I upload my zipped marketplace folder to the Claude API's archive validation endpoint and it passes, the marketplace is saved and connected to claude.ai at that point, isn't it?**

It isn't. The Validate Plugin Marketplace Archive endpoint only checks whether a plugin marketplace would synchronize into claude.ai, and it does so without connecting the marketplace or storing it. You upload the marketplace as a `.zip` of the marketplace directory to this path:

```
POST /v1/organizations/plugin_marketplaces/validate_archive
```

The repository counterpart, `POST /v1/organizations/plugin_marketplaces/validate_repository`, behaves the same way for a marketplace held in a public GitHub repository: it runs the synchronization check without connecting or storing the marketplace.